"Should I just drop it from state?" writes the on-call engineer for a ferry timetable assistant. A teammate changed the region in their Terraform settings that afternoon, and a cleanup run now halts with `Cannot tell whether the resource exists`.

The answer is no, unless the resource is truly gone. With `platform = "bedrock"`, the Anthropic Terraform provider manages Claude Managed Agents on Amazon Bedrock in the region set as `aws_region`. If the AWS account doesn't have Claude Managed Agents there, a run that reads or deletes a resource stops with this message. The resource remains in state, Terraform's record of what it manages.

The engineer checks two arguments: `aws_region`, and `workspace_id`, because a nonexistent Amazon Bedrock project triggers the same stop. After fixing the wrong value, she reruns the command. `terraform state rm`, which removes an entry from state, is reserved for a resource that no longer exists.